To find out why a light switch stopped pairing, a smart-home support agent lists the hub's settings from the shell. The listing includes the Wi-Fi password and a device access token, and the developer notices that her code forwards the whole text to Claude untouched.

With the Claude API's bash tool (`bash_20250124`), command output reaches Claude only through the `tool_result` block that the application builds and sends in its next request. That gives the application a clear place to intervene: after the command finishes and before the text becomes the block's `content`, it should redact credentials and other secrets.

The developer adds that step to the one function that assembles results, so the password and token are masked while the pairing errors remain readable. Redaction is one of several controls layered on top of running the session in an isolated container or virtual machine.